**Q: I believe Claude Code's `diff` mod and the built-in diff panel behave differently when you resume a session. Am I remembering that right?**

You are. With the `diff` mod, a resumed or continued session whose transcript already holds a qualifying edit (a successful edit by the main loop) opens the pane as soon as the terminal width is known. The usual terms for opening by itself apply, including the fullscreen layout, a wide enough terminal and file checkpointing.

The difference appears when the working tree lists nothing. The built-in panel opens on the history it restores even then. The mod does not, and leaves that case to the next edit or shell command that lands.